**Which permission does my key need to read Compliance API activities? Does it have to be a special kind of key?**

The key needs the `read:compliance_activities` scope. Two kinds of key can carry it for reading the Activity Feed of Anthropic's Compliance API: a Compliance Access Key or an Admin API key. Whichever you pick, confirm that the scope is on it before you call `GET /v1/compliance/activities`, and send the key in the `x-api-key` header. The Compliance API also has to be enabled for your organization.